The `summary` field of `SDKTaskProgressMessage`, the periodic `task_progress` message in the TypeScript Agent SDK, has two different origins depending on the kind of task. On a subagent task it contains a model-generated progress summary, and it is filled in only when the `agentProgressSummaries` option is enabled. On a backgrounded MCP tool call it contains the latest progress that the MCP server reported, whether or not `agentProgressSummaries` is on. The field is optional, so code should check for it.

```typescript
if (message.type === "system" && message.subtype === "task_progress" && message.summary) {
  console.log(message.summary);
}
```